**`max_turns` / `maxTurns` and `effort` (Claude Agent SDK)**

`max_turns` in the Python Agent SDK, or `maxTurns` in TypeScript, limits how many turns an agent can take, where a turn is one pass through the agent loop. A value such as 30 prevents runaway sessions. `effort` set to `"high"` gives thorough reasoning for complex debugging. If the limit is reached first, the result's subtype is `error_max_turns`, and the session can be resumed by its ID with a higher turn limit.

```python
from claude_agent_sdk import ClaudeAgentOptions

options = ClaudeAgentOptions(
    max_turns=30,
    effort="high",
)
```